`AnthropicClient`, the Claude API client in the Anthropic C# SDK, accepts configuration in three ways: from environment variables, from properties set manually in code, or from a mix of both. Constructing it with no arguments uses `ANTHROPIC_API_KEY`, `ANTHROPIC_AUTH_TOKEN` and `ANTHROPIC_BASE_URL`:

```csharp
using Anthropic;

AnthropicClient client = new();
```

Setting a property in an object initializer is the manual form:

```csharp
using Anthropic;

AnthropicClient client = new() { ApiKey = "my-anthropic-api-key" };
```